Lena, a blind content strategist, is checking a seven-screen signup flow with her screen reader. She needs to find the third screen, get at its contents, and back out again.

In Claude Design, the canvas is made of artboards, and each artboard holds layers such as text, shapes, and images. The way in by keyboard is the artboard's title. Lena presses Tab until she reaches one. Its name includes its position, such as artboard 1 of 7, so she knows where she is.

From the title she has two choices. Space selects the artboard itself. Return (Enter on Windows) goes inside it, to its layers.

When she has finished, Escape leaves the artboard, which stays selected. A second Escape clears the selection.